Automatic environment detection and injected org context are available in Claude Code, on the condition that it is opened inside a Salesforce DX project. Help with the project then arrives by way of validated skills, the Salesforce CLI and Salesforce-hosted MCP servers. The Claude marketplace listing attributes this behavior to Salesforce Development, the plugin for building apps and agents on the Salesforce Platform.